**Q: My Zoom RTMS connection keeps dropping at random and I can't find a pattern. Where should I look first?**

Look at how quickly your webhook handler responds. The RTMS webhooks reference in the Zoom plugin (`partner-built/zoom-plugin` in Anthropic's knowledge-work-plugins repository) names slow webhook responses as "the #1 cause of random disconnects."

The failure happens as a chain. Zoom delivers an RTMS event to your webhook endpoint, and if the handler takes too long to answer, Zoom assumes the delivery failed and retries it. That retry creates a second connection. Only 1 connection is allowed per stream, so the second connection kicks out the first. The fix is to return HTTP 200 immediately and do the processing afterwards.